**api-monitoring (Postman plugin)**

`api-monitoring` is one of the components in the Postman plugin for Claude. The listing says to use it when setting up recurring API checks, when running or diagnosing a Postman Monitor, or when changing that monitor's schedule. It also applies to reaching private APIs through a self-hosted runner. The component reuses collection assertions, meaning the assertions already in a Postman collection.